Browser toolset calls (`browser_toolset_20260801`, Claude API) impose three duties on an application that handles them itself. It executes the calls in the order given. It sends back one `tool_result` per call in the next `user` message, and each result echoes the toolset name, as in this abbreviated block:

```json
{"type": "tool_result", "toolset_name": "browser"}
```

It also answers all of the calls, because leaving any unanswered causes the next request to be rejected.